An engineering manager has been burned by tools that report problems which turn out not to exist, and she asks why she should believe this report. In the attack surface analysis of the Claude Security plugin for Claude Code, a finding has to earn its place in two steps. First, each finding needs a recorded trace through the code. Then a second agent, which is not given that trace, tries to prove the finding wrong.

Only findings that the second agent confirms are reported as findings. Refuted ones and unresolved ones are listed apart, so they remain available without being mixed into the confirmed set. When she assigns work to her team, she can start from the confirmed findings and look at the separate lists to see what was refuted or left unresolved.